SEP-2260, the Model Context Protocol (MCP) proposal created 2026-02-16, included a timeout requirement for nested requests, which are requests that a server sends while it is handling a client request. The parent request lasts longer in that situation, because its duration now includes the time the user takes to respond. Implementers MUST therefore make sure that transport timeouts, such as the HTTP request timeout, are sufficient for human-in-the-loop delays. Those delays may be unbounded.